Whenever Lucía, a backend developer, has a small design question about her Model Context Protocol (MCP) pull request, she tags the most senior people she can find. She believes their answer settles things fastest.

MCP's escalation rules point her lower. Decisions are made at the lowest level that owns the matter and are recorded in writing. Maintainers (stewards of a named area), WG Leads (working group leads) and IG Facilitators (interest group facilitators) handle day-to-day decisions within their scope. Her routine question therefore belongs with the Maintainer of that area.

Escalation is reserved for three cases: when she is blocked, when the decision has project-wide effect, or when a documented MCP process requires it. A choice that affects only one area and leaves her free to continue working meets none of them, so it stays with the Maintainer and gets written down.